A veterinary practice's scheduling software calls Claude through Google Vertex AI. Its developer wants to store the clinic's handbook once and point to it by a short identifier whenever a receptionist asks a question, instead of attaching the whole document.

On Claude Platform, that pattern belongs to the Files API: a file is uploaded once, and later Messages API requests name it by `file_id` in a content block. The Files API is not available on Google Vertex AI, and it is not available on Amazon Bedrock either. While this application runs Claude through Vertex AI, it has no Files API upload step and no `file_id` to reference, and moving to Bedrock would change nothing. Where the Files API is offered, Python code reaches it through `client.files` on an `anthropic.Anthropic()` client, with `anthropic` SDK 0.124.0 or later and no beta header.